Five platforms let a developer give Claude an advisory token allowance for a whole agentic loop, each in beta: Claude Models on Google Cloud (Anthropic managed), Claude Models on Google Cloud (Google managed), Microsoft Foundry, Claude Platform on AWS and the Claude API. The supported models are claude-mythos-preview, claude-mythos-5, claude-mythos-5-1, claude-mythos-5-2, claude-fable-5, claude-fable-5-1, claude-fable-5-2, claude-haiku-5-5, claude-sonnet-5-5, claude-sonnet-5-6, claude-opus-4-7, claude-opus-4-8, claude-opus-5, claude-opus-5-5 and claude-opus-5-6. The feature is task budgets, and its beta header is `task-budgets-2026-03-13`.